The cache probe accompanies the diff that changes a project's Claude API prompt caching. As a scratch script that sends one representative request twice and prints four usage meters per response, it lets the developer who receives the change measure the effect first-hand: one run on the old code, one run on the new code, and a direct comparison of the meters. Every run spends real tokens and may execute the project's tools.